`client.beta.webhooks.unwrap(body, {headers})` is the Anthropic SDK call that the claude-quickstarts Slack bridge for Claude Managed Agents uses on incoming Anthropic webhooks. Its `headers` argument must be a plain `Record<string, string>`, not the `Headers` object that a fetch request carries. The bridge's setup guide says to convert the headers first:

```ts
client.beta.webhooks.unwrap(body, { headers: Object.fromEntries(req.headers) })
```